**What really stops an agent from changing a read-only memory store when it runs in my own sandbox under Claude Managed Agents? And does the agent find out?**

Three things protect a store attached with `access: "read_only"` in a self-hosted sandbox. The `write` and `edit` tools refuse changes under the store's directory. The worker uploads nothing from it. On Anthropic's side, the memory-store endpoints also reject writes authenticated with the session's `secret`, the per-session credential carried by the work item.

The agent does learn of a refused `write` or `edit`, which comes back as a tool error. No other memory error reaches it: mount and background-sync failures go to the worker's log. Note that `bash` edits aren't blocked on the local disk, but they never sync.